"I already know the system prompt needs work, so let's start there," says the developer of a ski resort's Claude-powered guest assistant. His test runs record answer accuracy, cost and response time.

The `/claude-api hillclimb` workflow, which improves an app by repeatedly running a fixed eval and making changes, asks a different question first: what should the loop optimize? The goal is settled before anything else, even before choosing which part of the app to edit, because the loop behaves differently for each goal.

The options offered come from what the eval actually records, its metrics and its perf fields (performance measurements such as cost and latency). For the resort, that means raising accuracy, cutting cost per request, cutting latency, or moving to another model and recovering accuracy there. Only after he picks one does the workflow ask whether the system prompt is the thing to change.